Print statements marked "start", "called Claude", and "ran lookup" are how the author of a picnic-planning bot follows each question through the code. He wants one timeline that nests these steps.

An OpenTelemetry trace of the Messages tool runner provides it. The tool runner is the Anthropic SDK helper that runs your tools and sends their results back to Claude, and a span is one step in the trace. Start your own span, such as `answer_question`, and call the tool runner inside it. Your span is the root, with `anthropic.messages.tool_runner` beneath it.

The tool runner span holds its children one after another. With a custom `get_weather` tool, these are an `anthropic.messages.create` client span, then `anthropic.custom_tool_use get_weather`, then a second `anthropic.messages.create` client span for the final answer. The SDK emits the tool runner, client, and custom tool spans, so SDK tracing must be set up.